**Question:** Tight budget, but the task needs real reasoning. A friend suggested Claude Haiku 4.5. Was it actually positioned for that, or is she stretching?

**Answer:** She's describing the launch positioning accurately. When Claude Haiku 4.5 launched on October 15, 2025, Anthropic listed cost-sensitive deployments requiring strong reasoning as one of its ideal uses. The other two were real-time applications and high-volume processing. Anthropic also presented it as having near-frontier performance and called it the fastest and most intelligent Haiku model. Read those superlatives as of the launch date and as a comparison among Haiku models: they describe how Claude Haiku 4.5 stood in October 2025.